`next_page` is the pagination cursor in the response of List RBAC Role Permissions, a beta Claude API endpoint available only to Claude Enterprise organizations. It is an opaque string or null, and the caller passes it as the optional `page` query parameter on the next request. The response has two other fields: `data`, an array of `BetaRBACRolePermission` objects, and `has_more`, a boolean that indicates whether more results exist beyond the current page.

```
GET /v1/organizations/rbac_roles/{rbac_role_id}/permissions?page=eyJjdXJzb3IiOiAicmJhY19yb2xlXzAxIn0
```